**A coworker says a plugin exists in our marketplace, but I can't find it in Claude Code and can't enable it. Is my install broken?**

Organization policy is one possible explanation. Claude Code 2.1.85, released March 26, 2026, changed how plugins blocked by organization policy are treated. That policy lives in `managed-settings.json`. After the change, a blocked plugin could no longer be installed or enabled, and it was also hidden from marketplace views.

A plugin that is missing from the marketplace view and also can't be enabled fits that behavior. Ask whoever maintains your organization's `managed-settings.json` whether the plugin is blocked. Running `claude --version` tells you whether your install is 2.1.85 or later and therefore includes the change.